# One `tool_use` id, two results

An ordinary tool call on the Claude Messages API gets a single `tool_result`. With async tools, a feature for custom tools that take minutes, a slow call gets at least two, and both carry the same `tool_use_id`.

The first result acknowledges the call. A Python application hands the work to a background worker, for example with `executor.submit` on a `concurrent.futures.ThreadPoolExecutor`, files the future in a dict under the call's id, and replies at once:

```python
{"type": "tool_result", "tool_use_id": tool_use_id,
 "content": "Started the tests of billing. They are still running.",
 "status": "running"}
```

Quick tools skip all of this. They run inline and return a final result as for any tool call.

The second result closes the call. After a success, `content` holds the output and the block has no `status` field. After an error, `status` is `"failed"`, and `content` gives the name of the work followed by the error type and message, such as `billing: RuntimeError: The test run was stopped.` Anthropic's example loop, which runs on `claude-opus-5-6`, repeats the package name in its results because that can help Claude tell calls apart.

Where the second block goes depends on what has been stored in `messages`. If a response from Claude follows the running result, the final result travels in a later `user` message. If no response has been stored since, for instance because an empty one was left out, the new results join the last `user` message. That message is rebuilt from a dict keyed by `tool_use_id`, so a call's newer result takes the place of its older one.

This replacement is correct when a final result follows a first running result. It does not carry over to a loop that sends progress updates: an update has the same `status` as the first running result, and such a loop needs different rules.